Carta Healthcare achieves Inter-rater Reliability (IRR) scores of 98-99% with Claude, according to Anthropic's case study on the company, which describes this as the healthcare industry's gold standard for data quality. The scores apply to Carta's clinical data abstraction, the work of extracting answers for clinical registries from hospital records. The pipeline behind that work used Claude Haiku 3.5 and Claude Sonnet 4 to extract information, followed by Claude Sonnet to synthesize the evidence into suggested answers.